**Why did the same outdated repository name fail with `repository_renamed` last week and go through today on our Claude Tag Bundle?**

A former name can be accepted once another repository has taken it and you're allowed to add that repository. In the beta Claude Tag API for Claude Enterprise organizations, three common situations allow it:

- Your request also includes the renamed repository's current name.
- The list holding the repository changed after the rename, so the Bundle already stores the new name.
- The original repository was deleted or transferred.

The second can explain a change over time with no edit to your payload. Acceptance gives access to the repository that took the name and removes the renamed one if you omitted it.